To learn which Workspace a Claude API key belongs to, read the `workspace_id` in the key's record. Keys in the organization's default Workspace get no special placeholder, because the default Workspace's real ID appears there too. A workspace key looks like this:

```json
"scope": {
  "type": "workspace",
  "workspace_id": "wrkspc_01AbCdEfGhJkLmNpQrStUvWx"
}
```

This is the `scope` field of the `BetaAPIKey` object, which the beta Disable API Key endpoint sends back.